A categorization fix, according to the catalog-listings skill in Anthropic's anthropics/commerce-agents repository, is a listing update like any other, and Claude is to stage it (submit it for approval) in the same turn. The destination is a category that a catalog read returned. Failing that, it is the name the request implies, written into the note as the assumption. The preview shows the category before and after, and it is where the operator, the staff member using the merchant agent, corrects the name.